**Q: The sessionless MCP examples are all shopping carts. My server holds a browser instance open. Does that count as "application state"?**

Yes. In SEP-2567, the Model Context Protocol (MCP) proposal created on 2026-03-11, the cart is only the canonical example. It describes a sequence like this, where the cart exists implicitly per session:

```
add_item()
add_item()
checkout()
```

The proposal generalizes that to any stateful workflow and names a Playwright browser instance, a database transaction and an open file descriptor as cases. Your browser instance is session-scoped application state in this sense, and it is one of the categories SEP-2567 addresses by removing sessions in favor of explicit, server-minted handles passed through later calls.